**Will my Team plan's monthly API credits cover a vendor's app?**

*I linked our Claude organization to a vendor's product so we pay for our own usage. We get API credits each month with our Team plan, plus some from a startup program. I figured those would be spent first.*

Neither can be used here. With Linked billing, the Claude Platform OAuth beta that lets an app bill Claude API requests to your organization, some of Anthropic's promotional credits can't pay. The monthly API credits included with Claude Max, Ultra, and Team plans are among them. Credits from Anthropic's partner, VC, and startup programs are also ineligible.

What does work is credit bought in the Claude Console for your organization, or invoiced billing if your organization has it.